A Bash command containing `drop`, `Delete` or `MERGE` as a whole word is stopped before the Claude Code `db-reader` subagent can run it, as is one containing INSERT, UPDATE, CREATE, ALTER, TRUNCATE or REPLACE in any letter case. This test does the blocking:

```bash
if echo "$COMMAND" | grep -iE '\b(INSERT|UPDATE|DELETE|DROP|CREATE|ALTER|TRUNCATE|REPLACE|MERGE)\b' > /dev/null; then
  echo "Blocked: Write operations not allowed. Use SELECT queries only." >&2
  exit 2
fi
exit 0
```

Writes phrased without those keywords slip past, which is why a read-only database account remains necessary. The test sits in the hook script `validate-readonly-query.sh`.